The `.catch` handler on a mod's hook changed in Claude Code 2.1.301: it runs only when the hook throws or times out. Events raised beneath the hook's own calls now skip that hook without asking its `.catch`. Mods saw a second change in the release, to `$.env.set`, which now resolves in one of two ways. It gives `{}` once the variable is set or unset, and it gives `{ deny }`, saying why, when the write is not made.